The owner of a tabletop game generator sells each campaign book at a fixed price and needs to know what one book costs to produce. His spreadsheet assumes one API call per book, but a long book can pause partway and need further calls to finish.

With Resumable Messages, a beta feature of the Claude Messages API (beta header `resumption-2026-10-08`), a single turn can span several requests. A response can pause at `max_tokens` or the server timeout and return a token in `stop_details.resumption`, and a resuming request then carries on the same turn. One book is therefore one turn, which may consist of several requests.

The feature has its own pricing documentation, Resumable Messages pricing, which explains how the requests of a turn are billed. He should take the billing rules from there and build his spreadsheet around whole turns. Supported models include `claude-sonnet-5-6` and `claude-haiku-5-5`.